**For the Azure file store on self-hosted Claude Managed Agents, do I just give it a bucket name, as with GCS?**

Azure takes two settings rather than one bucket name. Each value of `files.store.backend`, the setting that chooses where file contents are kept, has its own keys:

- `azure`: `files.store.azure.account` (`CMA_FILES__STORE__AZURE__ACCOUNT`) names the storage account, and `files.store.azure.container` (`CMA_FILES__STORE__AZURE__CONTAINER`) names the container in that account.
- `gcs`: `files.store.gcs.bucket` (`CMA_FILES__STORE__GCS__BUCKET`) names the bucket.
- `directory`: `files.store.directory.path` (`CMA_FILES__STORE__DIRECTORY__PATH`) is the path of a directory that already exists.

None of these four settings has a default. The `azure` and `gcs` backends also need `store.backend: postgres`, while `directory` is for servers on one host.